**How a customer stops a co-browsing session**

Customers can stop co-browsing on their own in the Zoom plugin's Form Completion Assistant quick start (Anthropic's knowledge-work-plugins repository). Two lines do the work: one ends the Zoom Cobrowse SDK session kept in `sessionRef`, and the other hides the PIN help widget.

```javascript
sessionRef.end();
document.getElementById("help-widget").style.display = "none";
```

They run when the customer clicks the button with the id `end-session`, which sits inside that widget and is labelled "End Assistance".